Claude Managed Agents covers the endpoints `/v1/agents`, `/v1/sessions` and `/v1/environments`. It is not eligible for zero data retention (ZDR), with one exception: self-hosted Managed Agents under Legacy ZDR. The exception names Legacy ZDR only, not the beta EFS ZDR (Enterprise Frontier Safeguards) arrangement. Managed Agents is not HIPAA eligible, and that rating applies to all of its sub-features.